Lucia, an operations analyst, is building a weekly dashboard for a warehouse team. Her charts work, but she picks colors by eye, asks a coworker whether they look right, and is never sure the layout is sound.

The `/dataviz` skill in Claude Code is aimed at this kind of work. Version 2.1.198 (July 1, 2026) added it to provide chart and dashboard design guidance, together with a runnable color-palette validator, a check that can be executed against a set of colors. Lucia invokes the skill as a slash command and describes what she needs:

```
/dataviz review the charts in my weekly shipments dashboard and validate the color palette
```

The guidance speaks to her design questions, and the validator gives her palette a check she can run. If she is unsure her install includes the skill, `claude --version` shows whether she has reached 2.1.198.